An agent in Claude Managed Agents (beta) can push to a mounted GitHub repo even though no script in its container, agent-written or otherwise, is able to read or leak the credential. The token is added to a request only once that request is outside the sandbox. This covers `git pull`, `git push` and GitHub REST calls aimed at the attached repository. The mechanism is an Anthropic-side git proxy, which injects the `authorization_token` set on the `github_repository` resource.